**Can I hardcode the model that `"default"` fallback picked last week? I assume the mapping is fixed.**

Don't rely on it. In server-side fallback (beta, header `server-side-fallback-2026-07-01`), `"fallbacks": "default"` selects a model according to the category of the safety classifier's refusal. Anthropic defines that routing separately for each model and can change it.

Two more properties matter. The routing makes a single hop, so when the selected model also declines, its refusal is what you receive. And `"default"` gives you no entry in which to place settings. To control how the fallback model is configured, name the model in a list, where each entry carries its own settings:

```json
{
  "fallbacks": [
    {"model": "<fallback-model-id>", "thinking": {"type": "disabled"}}
  ]
}
```